A Files API upload paired with code execution is the recommended way to give Claude a data table that it has to compute over. The table is uploaded as a file, and Claude queries it by running code instead of reading every row as prompt text. Anthropic compared this with pasting the table into the prompt. Claude Sonnet 5 improved from 7 correct answers out of 25 to all 25, while the cost of the run dropped from $5.01 to $0.40.